**Q: In the FTP-to-REST example in Anthropic's Code Modernization Playbook, partners have to give up their CSV files once the API goes live, don't they?**

No, CSV stays supported. The playbook's integration modernization sample scenario, in which a logistics company uses Claude Code to move from FTP file exchange to a REST API, counts backward compatibility among its results, maintained through a CSV batch upload endpoint. That is one of three benefits the scenario lists. The other two are a reduction in integration errors through structured validation, and real-time tracking via WebSocket connections instead of FTP delays. All three belong to the playbook's sample scenario about the logistics company's partner integration system.